**We're comparing Arize AI and Braintrust for watching our Claude app. Does either one work with the platform's tracing?**

Both work. Arize AI and Braintrust are each Anthropic partner platforms that can receive OpenTelemetry traces from the Claude API and the Anthropic SDK. Arize AI is a unified observability and evaluation platform for AI, while Braintrust is an active observability platform for agents.

OpenTelemetry is a vendor-neutral standard, and a Claude trace records one request as spans, which are steps such as a model request or a tool use. Those traces help you debug failed or slow requests, track token spend and latency, and build evals from real traffic. Since the two products are both valid destinations, the ability to receive Claude traces won't separate them in your comparison.